Before launch, a solo founder named Wen has a prompt template for a help-desk assistant and no customer messages at all. Writing fake ones by hand is slow, and they all sound like her.

The Claude Cookbook recipe "Generate synthetic test data for your prompt template" can start from nothing. Its Python helper `get_test_data(prompt_template, examples, custom_planning=None)` builds a test-generation prompt, sends it to `claude-sonnet-5-5` through the Claude API, and returns the text of the reply. For a first test case, Wen passes an empty example list and no plan:

```python
planning_text = None
USER_EXAMPLES = []
result = get_test_data(prompt_template, USER_EXAMPLES, planning_text)
```

With no examples, the helper uses its prompt version that has no examples block. With no plan supplied, the prompt asks Claude to write its own reasoning in `<planning>` tags. It then asks for a complete value for each variable, meaning each `{{NAME}}` placeholder in `prompt_template`.